Noor stores every outcome of her agent's runs in a database. She keeps her own counter to remember their order, and she inspects the prompt text to guess which turns were just commands that never reached the model.

Version 0.3.268 of the TypeScript Claude Agent SDK added two fields that replace both workarounds. Result messages gained `result_index`, the result's position in delivery order within the run, counted from 0. The first result of a run has index 0 and the second has index 1, so she can sort rows by it within a run.

The same version added `local_command` to the result message of a turn that ran a slash command without entering the model loop. The field carries the command's name, which lets Noor label those rows directly.